An agent that works on its own for hours needs its progress and outputs to survive a disconnection. Anthropic offers this as long-running sessions, which operate autonomously and keep their work even when the connection drops. Alongside them, Anthropic takes care of secure sandboxing, authentication and tool execution so that the developer does not have to build them. Both features are part of Claude Managed Agents.